"Where do these email addresses actually come from?" asks the owner of a small recruiting agency, after a colleague suggests using FullEnrich, a plugin in the Claude marketplace that adds work emails and phone numbers to business contacts.

For the service called Waterfall Enrichment, the details come from outside companies. FullEnrich queries third-party contact-data providers in sequence, one after another, and the set it uses is the provider selection that the customer has configured. The agency's own configuration therefore governs which providers its lookups go to.

FullEnrich has published examples of these providers: ContactOut, Wiza and Hunter. They are given as examples, so the owner should not read the three names as the complete list.